**Who uploaded this Plugin version?**

The uploader of a Plugin version is reported in the version's record. In a sample response, that person appears with `email_address` `user@example.com`, `type` `user_actor`, and `user_id` `user_01WxYzAbCdEfGhJkMnPqRsTu`. The object carrying these values is `created_by`, returned by Create Plugin Version (`POST /v1/organizations/plugins/{plugin_id}/versions`). If no uploader was recorded, the field is null instead. This endpoint belongs to the Plugins API, which is exclusive to Claude Enterprise and is off limits to Claude Platform (Claude Console) organizations and to organizations that have HIPAA readiness enabled.